Estimators at a construction firm can cancel any helper pricing part of a bid, yet the same button behaves differently from click to click.

In a Claude Managed Agents (beta) multiagent session, each helper has a thread, and the effect of `user.interrupt` follows that thread's state. The button sends this (Python SDK):

```python
client.beta.sessions.events.send(
    session.id,
    events=[{"type": "user.interrupt", "session_thread_id": thread_id}],
)
```

| Target | Result |
|---|---|
| Child thread blocked on `requires_action` (pending tool calls) | Each call closes with an error tool result |
| Idle with `end_turn` or `budget_reached` | No-op |
| Terminated | 400 |

Two cases sit outside the table. A workflow run's thread follows the interrupt rules of dynamic workflows. And when a self-hosted environment's worker failed the work item it claimed, the session sits `idle` and an interrupt re-queues that work. Have the button's handler expect the 400.